**When a HIPAA-enabled org gets a 400 around thinking titles, what exactly sets it off: the `display` value or something else?**

The beta header sets it off. Thinking titles are short status lines that the Messages API streams while Claude reasons, and they are not eligible for HIPAA. Because of that, any request from a HIPAA-enabled organization that sends `thinking-display-titles-2026-12-01` returns a 400 error. Changing only the `display` value is not the fix while the header is still on the request.

Make two changes together. Remove `thinking-display-titles-2026-12-01` from the request (in the Python SDK, from the `betas` list), and set `thinking.display` to something other than `"titles"`. The second change matters because `"titles"` without the beta header also returns a 400 error.